Team norms written in a separate document only help the people who look them up. A Claude Enterprise admin who wants best practices and guardrails to reach users while they are working with Claude can have that guidance applied to all conversations in the organization, much like an org-wide system prompt. Users take no extra step, so habits can change with no added friction. The feature that does this is called organization instructions.